Chatbase agents, the AI chatbots that teams build on the Chatbase customer support platform, run on several channels according to the company's Claude marketplace listing. As live chat they work on a team's website, WhatsApp, Instagram, Messenger, Slack and email. On the phone they run as AI voice agents. When a conversation is passed to a person, which the listing calls human handoff, it goes through the Chatbase help desk, HubSpot or Salesforce.